Reading and replying are possible through the Confluence Cloud REST API, while anchoring a fresh text selection is not. That restriction, stated in the confluence-api skill's reference in Anthropic's claude-tag-plugins repository, applies to remarks tied to highlighted text, which people create in the editor and which are called inline comments. Discussion that concerns the page as a whole sits in a thread at the bottom instead, and that other kind is the footer comment.